**My agent only reviews code and never edits it. If I mount the repo read-only, I'm safe, aren't I?**

Read-only is the right mount for a Claude Code or Agent SDK agent that analyzes code without modifying it. In Docker, add `:ro` to the volume:

```bash
docker run -v /path/to/code:/workspace:ro agent-image
```

That stops changes to the directory, but it does not hide what is in it. Even read-only access can expose credentials, because the agent can still read files such as `.env` or private keys. Exclude or sanitize sensitive files before you mount. Also consider copying over only the source files the agent needs, or filtering the directory in the style of `.dockerignore`.